**Claude's reply had a sentence of text plus the tool call. What does `messages` hold when I curl the result back?**

Three entries, in order: the original question, Claude's assistant turn replayed, and the result. In this Claude Messages API example, the replayed turn carries both the text block and the `tool_use` block (the tool call):

```json
"messages": [
  {"role": "user", "content": "What is the weather in Paris?"},
  {"role": "assistant", "content": [
    {"type": "text", "text": "Let me check the weather."},
    {"type": "tool_use", "id": "toolu_abc123", "name": "get_weather", "input": {"location": "Paris"}}
  ]},
  {"role": "user", "content": [
    {"type": "tool_result", "tool_use_id": "toolu_abc123", "content": "72°F and sunny"}
  ]}
]
```

The body of this follow-up cURL request also resends the `tools` array, with the same `get_weather` definition used in the first request, alongside `model` (for example `claude-opus-5-6`) and `max_tokens`.